**Q: We upgraded our Claude apps gateway and users suddenly get more MCP servers. Nobody edited the policies. What changed?**

Check whether the gateway uses `policy_mode: layered`. Claude Code 2.1.321, dated November 9, 2026, changed that mode so that managed MCP servers add up over every policy that matches, including a policy with `match: {}`. The release warned that a gateway already on layered mode serves more after the upgrade, which fits what you are seeing. To understand a user's new set of servers, look at all the policies that match them, the `match: {}` one included, and combine their managed MCP servers.